Anthropic support handles requests to turn off the **Continue with Claude** dialog box for a connector listing. That dialog box belongs to sign-up from your connector, a feature of the signing in with Claude beta, and appears to people who add your connector in Claude. Switching it off isn't instant: the change takes about 2 hours.